`cmek_key_unreachable` is an HTTP 503 error code of the Claude Messages API (`POST /v1/messages`). It means that the workspace's customer-managed encryption key could not be reached. The first step is to retry the request. If the error continues, check that the key is available in your key management service, or contact Anthropic support.